Marcus created a lead agent for producing podcast show notes and listed its helpers by plain ID. Now he wants to see exactly which edition of each helper the lead will call on.

In Claude Managed Agents on Amazon Bedrock (beta), the returned agent object answers this in `multiagent`. The field is null when the agent is single-threaded. Otherwise it is a `coordinator`, with an `agents` roster of the agents it may spawn as session threads. A Create Agent request can list an ID string, a versioned reference or `{"type":"self"}`, but the response resolves each entry to a specific version:

```json
{
  "multiagent": {
    "type": "coordinator",
    "agents": [
      {"type": "agent", "id": "<agent ID>", "version": 3}
    ]
  }
}
```

Marcus checks `multiagent` for null first, then reads `version` from each roster entry. Every entry has the same three fields, so one parser covers them all.